**Two layers around the env and session files**

The env and session files of the Claude Cookbook's scheduled repository reviewer live in a service directory that the agent should not read. One barrier exists already: the `PreToolUse` hook denies reads that resolve outside the reviewed repository, and this covers the service directory. The recipe, built on the Claude Agent SDK for Python, adds another barrier that does not depend on the hook. Whenever `review_options` receives a `service_dir` value, it assigns a Read rule for that path to `disallowed_tools`; without `service_dir`, no such rule is added.

```python
options.disallowed_tools = [f"Read(/{service_dir}/**)"]
```